Before each commit, a frontend developer goes through the same routine: tests, linter, a look at what changed, then a tidy commit message. She wants it bundled into one short command but has no wish to write a definition file herself.

Claude Code will create a skill, a reusable named command for a multi-step task, from a plain-language request. The pattern is `make me a /[name] skill that [steps]`. Her version reads:

```
> make me a /ship skill that runs the tests, runs the linter, looks at git diff, and drafts a conventional-commit message — then shows me the message without committing
```

In response, Claude Code writes a `SKILL.md` file to `.claude/skills/ship/`. The folder carries the name she chose for the command. No prior configuration is required, and her steps can include limits, such as showing the message and stopping short of the commit.